**Message threads and an organization's other ZDR features**

Message threads are a beta Messages API feature in which Claude Platform briefly keeps a conversation so that clients upload only new turns. Thread requests, meaning `/v1/messages` calls that include `thread`, are not eligible for zero data retention (ZDR). The exclusion is confined to the feature itself: an organization that adopts threads can go on using other ZDR eligible features, and that use is unaffected.